**Q: Before I write any real code, I'd love to just poke at one of our Claude Tag Bundles from the terminal. Got a command, and where does my key go?**

This curl command calls the Claude API's beta Get Bundle endpoint:

```bash
curl https://api.anthropic.com/v1/organizations/claude_tag/bundles/$BUNDLE_ID \
    -H 'anthropic-version: 2026-10-21' \
    -H 'anthropic-beta: experimental-claude-tag-2026-10-21' \
    -H "Authorization: Bearer $ANTHROPIC_API_KEY"
```

Your API key travels as a Bearer token in the `Authorization` header, so set `ANTHROPIC_API_KEY` first. Set `BUNDLE_ID` to the Bundle's identifier, which starts with `capp_`. A 200 response holds a `BetaClaudeTagBundle` object for that Bundle, the named set of access Claude can use in a Slack channel or workspace, without the details of what it grants.